Tomás tags incoming marketplace listings by category and wants the label back immediately, with no reasoning written first. His pipeline can call Opus 5.5, Sonnet 5.5 or Haiku 5.5 on the Claude API, and he planned to use one shared "off" switch for all three.

One switch will not cover them. Thinking, the reasoning a model writes before and between its answers and tool calls, can be fully disabled on only one of these three models: Haiku 5.5. The setting works only at `high` effort or below. The relevant request fields are:

```json
{
  "thinking": {"type": "disabled"},
  "output_config": {"effort": "low"}
}
```

Opus 5.5 and Sonnet 5.5 do not accept `disabled`; the lowest that Sonnet 5.5 goes is `{"type": "between_tools"}`. Tomás should route this job to Haiku 5.5 and keep thinking off only if his eval shows the labels staying accurate.